**Deploying a manifest with `mail.delete` disabled**

A Claude for Outlook manifest that disables `mail.delete`, the setting that stops Claude from deleting mail, is uploaded in the Microsoft 365 Admin Center. If the manifest was deployed before, raise the number in its `<Version>` element first. The setting applies only to the add-in installed from this file. For that reason, remove any deployment from the store and turn off store installs for your users.